**Controlling web fetches by hostname in Claude Code**

To approve, deny, or ask about fetches according to the site they target, Claude Code compares the requested URL's hostname with a pattern you supply. Capitalization makes no difference, and neither does a final dot: `example.com.` is treated as `example.com`, whether the dot is in the pattern or in the hostname. Patterns may use `*`, provided you run v2.1.172 or newer, since wildcards need that version to match fetches. The pattern follows the `domain:` prefix in a WebFetch rule:

```text
WebFetch(domain:*.example.com)
```